**Reading a single MCP resource**

Fetching the contents of an MCP resource in a Python Agent SDK session takes two pieces of information: which MCP server to ask, and which resource URI to read. They are passed as plain strings in the input fields `server` and `uri`. The built-in tool that takes this pair is called `ReadMcpResourceTool`, with the `Tool` suffix as part of its name.

```python
# Input of ReadMcpResourceTool
{"server": str, "uri": str}
```